A file called `nul` turned up in Henrik's project folder on Windows. He is a game developer, he hadn't created it, and nobody on his team recognized it. The only recent change to his setup was customizing Claude Code with a hook and a status line that a friend had shared.

The diagnostic command `claude doctor` is the tool to run here. In version 2.1.359, released January 5, 2027, Claude Code added a Windows-only `claude doctor` warning that explains a stray file named `nul` left by a hook or status line. Henrik runs it from his terminal:

```bash
claude doctor
```

The warning explains the file, and since a hook or a status line is what leaves it behind, those two customizations are where he should look.